An administrator who wants user-added skills checked for hidden code execution, exposed credentials, data exfiltration, or similar signs of malice can have Claude Desktop on third-party (3P) do that check. It applies to skills that users create or upload in the app, and on version 20.10192.0 or later it extends to uploaded plugins as well. Nothing is checked until the administrator enables it. The feature is called skill scanning.